A structural biologist has studied his target only in complex with its receptor. Before a design run he has two questions: what the domain looks like with nothing attached, and how much of its surface an existing drug covers.

For the human PD-L1 target, the Binder Gauntlet sample in Anthropic's life-sciences repository fetches a structure for each question. PDB entry 5C3T, saved as `target/5C3T.cif`, is the PD-1-binding IgV domain of human PD-L1 on its own and gives an unbound view of the design construct. PDB entry 5X8L, saved as `target/5X8L.cif`, is PD-L1 in complex with the Fab (the antigen-binding fragment) of an approved anti-PD-L1 antibody. It shows which part of the face a therapeutic antibody covers, and the README marks it as optional. Both files arrive when he runs `fetch-sample.sh`.